**Q: For `claude_meetings_reply_limit_guests` in the Claude Compliance API, I've been labeling a null `previous_value` as "members chose", same as the members version. Is that correct?**

Change that label to "default applied". On `claude_meetings_reply_limit_guests`, a null `previous_value` means the setting had not been set for the organization, so the default applied. The "members chose" reading belongs to `claude_meetings_reply_limit_members`.

The guests update records a change to the Claude Meetings limit on how replies from members' connectors post in meetings with other external guests, while the members update covers meetings with only members and trusted guests. Its `previous_value` and `current_value` are optional and can be `"members_choose"`, `"never_post"`, `"require_review"`, `"unspecified"` or null. It arrives in the `updates` array of a `ClaudeOrganizationSettingsUpdated` activity from `GET /v1/compliance/activities`.